# Practice Set: Planning a Ticket-Triage Session

You are using the Python SDK with Claude Managed Agents (beta, header `managed-agents-2026-04-01`) and a saved agent that triages engineering tickets. Decide when each need can be met.

**Exercise 1.** Tomorrow's session should use different `skills` from the saved agent.
*Solution:* Supply agent configuration overrides when creating the session. Like `model` and `system`, `skills` cannot be altered afterward; only `tools` and `mcp_servers` can.

**Exercise 2.** The agent was saved with an `inference_geo` pin, and one session should run without it.
*Solution:* Clear the pin with a `model` override at creation, which affects that session alone. The pin belongs to the model configuration, which is fixed once the session exists. It can otherwise be set when the agent is saved.

**Exercise 3.** An existing session, `idle` and free of open workflow runs, should from now on have the agent toolset plus Linear's MCP server and nothing else.
*Solution:* Replace both arrays, giving the toolset an `mcp_server_name` equal to the server's `name`:

```python
client.beta.sessions.update(
    session.id,
    agent={
        "tools": [
            {"type": "agent_toolset_20260401"},
            {"type": "mcp_toolset", "mcp_server_name": "linear"},
        ],
        "mcp_servers": [
            {"type": "url", "name": "linear", "url": "https://mcp.linear.app/sse"}
        ],
    },
)
```

**Exercise 4.** A teammate asks how long the triage transcript is kept and whether zero data retention (ZDR) applies.
*Solution:* The session is a stateful resource, and its transcript persists until someone deletes it. Managed Agents is not ZDR-eligible, apart from self-hosted Managed Agents under Legacy ZDR.